What `confirm` approves, in the beta browser toolset of Anthropic's Python and TypeScript SDKs, is a call against the page as the last state report showed it. `confirm` is the callable that returns true or false before one of Claude's browser calls runs. Its answer rests on that most recent report and nothing later. The page can change before the approved call runs, so the call may act on a page that differs from the one the approval was based on.